# Case study: why is `stop_sequence` `None`?

A developer using the Anthropic Python SDK sees `stop_sequence` come back as `None` and wants to know exactly what the Claude API returned for that request.

**Step 1: capture the headers along with the message.** She reroutes the call through `.with_raw_response`, a property that exists on resources such as `client.messages` and on the client itself. The result exposes the raw HTTP response, and `.parse()` produces the object that `messages.create()` would have returned.

```python
from anthropic import Anthropic

client = Anthropic()

raw = client.messages.with_raw_response.create(
    model="claude-opus-5-6",
    max_tokens=1024,
    messages=[{"role": "user", "content": "List two rivers in Spain."}],
)
request_id = raw.headers.get("request-id")
message = raw.parse()
```

**Step 2: separate null from absent.** The attribute alone cannot answer her question, because the SDK gives `None` for a documented field both when its value is `null` and when the response omits it. She inspects `model_fields_set`:

```python
if message.stop_sequence is None:
    if "stop_sequence" in message.model_fields_set:
        print(request_id, "stop_sequence was null")
    else:
        print(request_id, "stop_sequence was not returned")
```

**Step 3: confirm what was sent.** To check the outgoing request, she turns on the SDK's logging, which is built on Python's standard `logging` module:

```bash
export ANTHROPIC_LOG=debug
```

The `info` level would have written only a line per request. She picks `debug` because it adds request bodies, which means her prompt text shows up in the output. Since debug logs can also include credentials, she keeps the output private and does not paste it into the team chat.